When a pull request to the Anthropic SDK for Go adds a public option that its description never mentions, the reviewer raises it as Important, and the same goes for an unlisted new public name or parameter. If turning off the PR's feature leaves some changed behavior in effect, that is Important too. Breaking a rule in the repository's `CLAUDE.md` gets the same label, with the rule quoted in the report. All three instructions come from `REVIEW.md` in anthropics/anthropic-sdk-go.